**Q: How does Anthropic security-test software in staging before it ships?**

Anthropic uses its staging environment for common practices: external penetration testing for major launches, and periodic DAST (dynamic application security testing) scans that catch logic bugs static scans have missed or can't see.

Deputy CISO Jason Clinton wrote on July 21, 2026 that with larger volumes of code shipping more frequently, periodic dynamic testing "doesn't seem so dynamic anymore." At that time Anthropic was implementing continuous AI-powered DAST scans in staging. These look for vulnerabilities at the system level, where the assumptions between two or more services are incorrect. His enduring principle for the Deploy (CD) stage is that dynamic testing should match deployment cadence.